**What does `ant apply` do, and is it a separate system from the Claude Managed Agents API?**

It isn't separate. `ant apply` is a command in the Anthropic CLI. You keep your agent and environment definitions as files under version control, and the command syncs them to the platform. Underneath, the CLI drives the same Managed Agents REST endpoints that the SDKs drive, so the CLI and the SDKs are two clients of one beta API.

For defining agents and environments, files synced with `ant apply` are the route most users should take. The endpoints are still available if you want to call them yourself, either through SDK methods such as `client.beta.agents.create` and `client.beta.environments.create` in Python or TypeScript, or over HTTP with the `anthropic-beta: managed-agents-2026-04-01` header.